**Building a throttling layer for the Compliance API. Can you list everything that is limited beyond the main per-minute budget?**

The main budget is the shared limit: 600 requests per minute per parent organization, across every `/v1/compliance/*` endpoint. Four kinds of request also count against something else:

- The remote session endpoints (sessions that run in the cloud) carry a second request budget.
- The remote session list has a lower limit when called with `order_by=updated_at`.
- The Security posture endpoint has a lower limit of its own.
- Project and file deletes in the new projects experience draw on a delete budget.

The local session endpoints (sessions that run on users' machines) count only against the shared limit. Their messages endpoint can still return a 429 with the code `transcript_read_server_busy`, which comes from no request budget.